To see which members an organization-owned Plugin is for, a developer can retrieve its installation settings from the Claude API. They come back with the newest-created setting at the top and older ones after it. The request is a `GET` on the Plugin's `installation_settings` path, with the Plugin identified by `{plugin_id}`:

```
GET /v1/organizations/plugins/{plugin_id}/installation_settings
```

This beta endpoint is named List Plugin Installation Settings.